One company can acquire IP in one contract and grant it in the next. An in-house lawyer with an employment agreement in hand sits on the receiving side, and the same lawyer turning to an out-license that day sits on the granting side, so the review posture flips. A single answer recorded at setup would therefore not hold across agreements. For this reason the ip-clause-review skill in the ip-legal plugin of anthropics/claude-for-legal has Claude determine granting, receiving or both per document.